**A teammate offered to look at my failing `ant` command if I forward the `--debug` log. Anything I should do first?**

Read through it before you send it. With the global `--debug` flag, the Anthropic CLI (`ant`) writes HTTP requests and responses to stderr, and it redacts only a fixed list of request headers: `Authorization`, `X-Api-Key`, `Cookie` and a few others.

Everything else appears in full:

- request and response bodies, which can contain prompts, uploaded files and vault secrets
- all response headers
- request headers outside the fixed list, such as a token supplied through `ANTHROPIC_CUSTOM_HEADERS`

A masked `Authorization` line therefore says nothing about the rest of the log. Remove any secret or private content you find in the bodies and headers, then share what is left.